**Briefing for buyers: reading the candidate supplier list**

When the supplier-quote-request skill of the Claude for Manufacturing plugin prepares a sourcing package, it includes a list of candidate suppliers. Three features of that list matter to the buyer who receives it.

The names come from the ERP vendor records. They are the existing qualified suppliers for the commodity, with the current supplier added for comparison. A supplier that caused the flag behind the request is not dropped. It stays on the list with a clear mark, so that the incumbent's price can be read next to the alternates. The skill notes that a corrective action with the incumbent is sometimes the answer rather than a change of supplier.

A part with exactly one qualified supplier is flagged loudly. The skill regards this single-source finding as usually more important than the sourcing package in which it appeared. With one qualified supplier, a quality problem at that supplier stops production and no path around it exists. An alternate source is insurance, and by the time a plant discovers that it needs one, it is too late to get it.

The expected requalification path is stated alongside the candidates. An alternate cannot simply begin shipping. It must be qualified through sample parts, first article inspection, often a full PPAP (the automotive production-part approval package) and sometimes a site audit, and this takes weeks to months. Claude is told to spell out the path so that nobody reads an alternate as available next month. The skill gives that long lead time as the whole argument for starting a sourcing action off the back of a quality finding.